`wsUrl` is the connection address built by the WebSocket example in the Zoom plugin's guide "Retrieve Meeting Details and Subscribe to Events". Its base is `wss://ws.zoom.us/ws`, and it carries two query parameters: `subscriptionId`, the ID of the WebSocket Event Subscription, and `access_token`, the OAuth access token. The example passes the finished URL to `new WebSocket`.

```javascript
const wsUrl = `wss://ws.zoom.us/ws?subscriptionId=${subscriptionId}&access_token=${accessToken}`;

ws = new WebSocket(wsUrl);
```